**Is the list of marketplace `source` values final? I'd like to hardcode it in our inventory dashboard.**

It isn't final. In the Plugins API, which manages plugins in Claude Enterprise organizations, every string value might gain new values at any time. That covers a marketplace's `source`, component types, `reach`, the content scan fields, and error codes.

You can still map the values you know to friendly labels, but give the mapping a fallback. When a value arrives that your code doesn't recognize, treat it as any unknown string and keep going. A dashboard could show the raw value, for instance, so that one new `source` doesn't break the whole inventory. For an unfamiliar `error_code` in an error response, handle it the way you handle its HTTP status.